The owner of a two-person catering software startup has only a half-formed idea for an agent and dreads a wall of setup questions. The launch-your-agent skill, a Claude Code skill in the anthropics/launch-your-agent repository for building on Claude Managed Agents, is designed to open light. It begins with a couple of warm sentences, 2–3 archetype examples and an open question. Caveats and guardrails come up briefly at the moment they matter, not in a block at the start. After her first answer, the skill lets her explain with one open follow-up before any suggestions, reshaping or menus. It then takes one cluster of topics at a time, uses AskUserQuestion menus for choices that can be enumerated, and asks at most one open-ended question per turn.